**The runner's `/healthz` JSON body**

The `GET /healthz` response of a Claude Code self-hosted runner, the process that executes cloud sessions in a self-hosted environment (public beta on Team and Enterprise plans), carries a JSON body describing current state. Its fields are `status`, `runner_id` (form `ccrunner_...`), `active_sessions`, `connected`, `last_error`, `last_poll_at`, and `last_poll_age_ms`. `connected` and `last_error` require Claude Code v2.1.347 or later.

```json
{
  "status": "ok",
  "runner_id": "ccrunner_...",
  "active_sessions": 2,
  "connected": true,
  "last_error": null,
  "last_poll_at": "2026-03-31T18:04:11.220Z",
  "last_poll_age_ms": 842
}
```